Claude Managed Agents treats sessions and dreams differently in a workspace where Anthropic Human Review (Anthropic's review of automated safety findings) is off. Sessions run when three things are all true: Claude Platform is used directly and not through a cloud provider, the workspace uses Enterprise Frontier Safeguards for the organization itself and not to offer it to customers, and no user profile is attached. Dreams don't run there, even with all three satisfied.